**Q: I lead a content team and wrote our tone notes myself. In the Brand Voice plugin's ranking, do those carry the same authority as something from marketing leadership?**

They score lower on that factor. The discover-brand skill in Tribe AI's Brand Voice plugin has an authority factor weighted at 20%, which treats higher organizational authority as a sign of more trustworthy brand definitions. Material authored by the official brand team or the C-suite scores 1.0, and material from marketing leadership scores 0.7. Team leads and senior ICs (individual contributors) get 0.4, which is where your notes would fall. Work by an individual contributor or an unknown author gets 0.2.